`refreshInbox: true` appears in the `ActionResult` returned by the urgent-support action of the email-agent demo (`anthropics/claude-agent-sdk-demos`), a one-click chat operation that changes emails by labeling and starring them. The TypeScript handler returns it next to a `data` object of three counts. The CEO summary action modifies no emails and omits the field.

```typescript
return {
  success: true,
  message: summaryMsg,
  data: {
    totalChecked: emails.length,
    urgentFound: urgentEmails.length,
    vipCount
  },
  refreshInbox: true
};
```